Filesystem access scope and tool calls are the Medium-concern risks in enterprise vetting of Agent Skills. The first covers paths outside the Skill directory, broad glob patterns and path traversal (`../`), any of which might access unintended data. The second covers instructions directing Claude to use bash, file operations or other tools. Reviewers should list all bash commands, file operations and tool references to see which operations are performed.